The tool runner, Claude's beta SDK helper for the agentic loop, is absent from the Rust SDK in both streaming and non-streaming form. Where it exists, in Python, TypeScript, C#, Go, Java, PHP and Ruby, it runs tools when Claude calls them, handles the request/response cycle and manages conversation state. Rust code takes the alternative route, the manual loop, in which the program itself handles tool calls, tool results and conversation management.